Exposing a public endpoint is a requirement to plan for if a support ticket system is going to trigger your Claude routing code through webhooks. The ticketing system delivers its events to that endpoint, after which your service classifies and routes the ticket. Of the two integration designs for Claude ticket routing, push-based and pull-based, the one that carries this cost is the push-based design.